**We never enabled dynamic workflows on our self-hosted Claude Managed Agents install, so I can ignore them. Correct?**

No, because dynamic workflows are on by default. You don't have to enable this beta feature for it to be active on a self-hosted Claude Managed Agents server.

What deserves your attention is where the code executes: dynamic workflows run agents' scripts inside your server. Decide deliberately whether you want to keep the feature on. The default here is the reverse of features such as MCP servers, Git repositories, web tools, and the Files API, which stay off after installation until you set them up.